**`PermissionListResponse`**

`PermissionListResponse` is an object type in the Claude Compliance API reference for role permissions. Its description reads "Permission granted by a role." The object appears under the heading Permission List Response on the Permissions page, which also documents List Compliance Role Permissions, the endpoint at `GET /v1/compliance/organizations/{org_uuid}/roles/{role_id}/permissions`.